**Rejecting webhook requests with a bad signature**

Before trusting a Claude Managed Agents webhook, a server can recompute the signature: HMAC-SHA256 over the unparsed request body, keyed with the `whsec_...` secret from the Console and rendered as hex. If `hmac.compare_digest` finds it differs from the `x-anthropic-signature` header, the answer is 401. Only after that is the JSON parsed, with `resource_id` giving the session id and `event_type` selecting the branch. This sequence comes from the Python FastAPI reference handler that the Claude Cookbook published on April 8, 2026.

```python
# inside a FastAPI route: req is the Request,
# x_anthropic_signature is the header value
body = await req.body()
expected = hmac.new(WEBHOOK_SECRET.encode(), body, hashlib.sha256).hexdigest()
if not hmac.compare_digest(expected, x_anthropic_signature):
    raise HTTPException(401)
event = json.loads(body)
session_id = event["resource_id"]
event_type = event["event_type"]
```